**A town-council archive crosses the 100,000-token line**

Residents ask a civic website what their council decided about parking, zoning and bin collection. The site runs on Claude Haiku 5.5 through the Claude API. Its developer counts only the freshly sent text, about 8,000 tokens, and assumes every question lands in the cheap tier.

That count is incomplete. Claude Haiku 5.5 has two sets of per-token prices, and prompt length decides which one a request pays. A prompt over 100,000 tokens pays the higher set. The length includes all input tokens: uncached ones, those read from the prompt cache, and those written to it.

Suppose a request reads 70,000 tokens of old minutes from cache, writes 25,000 tokens of new minutes to cache, and adds 8,000 uncached tokens. Its prompt is 103,000 tokens, so the higher prices apply. The developer should sum all three kinds of input before predicting cost.